**Q: I'm new to this, and the GEO study I want to reanalyze mixes several kinds of data. Is there a way to see what's in there and pick from a list, instead of pulling everything?**

A: Yes. For studies with multiple data types, the GEO/SRA acquisition guide in the nextflow-development skill of Anthropic's bio-research plugin recommends interactive mode, switched on with `-i`:

```bash
python scripts/sra_geo_fetch.py download GSE110004 -o ./fastq -i
```

The script prints a numbered menu of sample groups. Each entry shows the sample count, the range of GSM sample accessions and the size. In the guide's GSE110004 output, [1] is paired RNA-Seq (42 samples, ~87.4 GB) and [2] is single RNA-Seq (7 samples, ~4.5 GB). Option [0] downloads all 49 samples. You type your number at the prompt `Enter selection (0-2):`.